**`disableAllHooks` must be sent as a Boolean**

`disableAllHooks` is a value that an app can send when it starts Claude Code, and Claude Code expects a Boolean: `true` or `false`, written without quotes. If the launching app sends some other form, Claude Code reports `Not a Boolean, but it can still turn off hooks and block command-sourced plugins` or `sent a non-Boolean disableAllHooks`. As the first message warns, the malformed value is not harmless. The correction belongs to the developer of the app that started Claude Code.

```json
"disableAllHooks": false
```